# Code review: a launch script that sets Claude Code's compaction point

The script under review starts Claude Code and tries to make it compact conversations at 200,000 tokens:

```bash
#!/bin/sh
export CLAUDE_CODE_AUTO_COMPACT_WINDOW=200
claude
```

**Comment 1: `200` is not 200,000 here.** The author probably copied the shorthand from `/autocompact 200`. That command and the `--autocompact` flag treat a bare number from 100 to 1000 as thousands, and also accept plain counts like `200000` and suffixed sizes like `500k` or `1M`, always 100K tokens or more. The environment variable reads an unsuffixed number as an exact token count, so this line requests 200 tokens.

**Comment 2: what actually happens.** Claude Code shows a warning of the form `reads as <N> tokens, so Claude Code treats it as the 100k minimum`. The session then uses whichever is smaller, 100,000 tokens or the model's context window, which is not the intended 200,000.

**Suggested change:**

```bash
export CLAUDE_CODE_AUTO_COMPACT_WINDOW=200000
```

`200k` is also valid, but only on Claude Code v2.1.304 or later.

**Comment 3: an alternative for a single launch.** With the variable removed, the flag does the job:

```bash
claude --autocompact 200k
```

It overrides any settings scope, managed settings among them, and does not alter the user's saved setting. Keeping a usable variable alongside it would defeat the flag, since the variable takes precedence.

**Comment 4: the ceiling.** Whichever method is chosen, Claude Code limits the auto-compact window to the context window of the model.